An indie studio generates tavern dialogue for its role-playing game through the Claude API and is comparing two models. Needing a grader, the developer reused the client configuration already in the script, so one contestant now scores both its own lines and its rival's. It wins by a hair.

The result is suspect because of self-preference. An LLM judge, a model that grades outputs, tends to favour text resembling its own when it comes from the same family as a model under test. The basic rule is to avoid having the exact model under test act as its own judge.

A narrow margin calls for more care. For close calls, consider a judge from a different model family, or a small jury of several judges. Record the judge's cost separately, under `judge_model` and `judge_usage`, so it neither hides nor dampens cost differences between the two variants.